**Q: I figured I should put every proxy in front of our Claude apps gateway into `listen.trusted_proxies`. Is that the right approach?**

No, being in front of the gateway is not enough. List a proxy in `listen.trusted_proxies` only if that proxy itself adds the connecting address to the `X-Forwarded-For` header. A proxy that does not add the address itself should stay off the list.

Claude Code 2.1.318 (November 4, 2026) updated the Claude apps gateway's log hints about `listen.trusted_proxies` to say exactly this. Go through your entries one by one, confirm that each proxy writes the connecting address into `X-Forwarded-For`, and remove any entry for a proxy that doesn't.